**Controlling when the modernization pane appears**

To keep the code-modernization plugin's live pane in Claude Code from opening unless asked, set its `panel` option to `command`; to have no pane and no status bar above the prompt at all, set it to `off`. Showing or hiding the pane from the keyboard, including over legacy code that has not been analysed, is done with `/modernize-panel`. If the workspace turns out to hold nothing to display, the pane reports that and points the user to `/code-modernization:modernize` as the single command to type.